Ingrid has inherited a large scheduling application for a veterinary practice and must add appointment reminders. She does not know whether anything similar exists in it, how it is structured, or how its screens are usually built.

The second phase of the `/feature-dev` workflow, called Codebase Exploration, addresses these unknowns. The workflow belongs to the Feature Development Plugin in Anthropic's `claude-plugins-official` repository, and the goal of Phase 2 is to understand relevant existing code and patterns.

It launches 2-3 `code-explorer` agents, the plugin's specialized agents for exploring a codebase, and they run in parallel. Each one takes a different aspect, such as similar features, architecture or UI patterns. For Ingrid, those aspects line up with her three questions: what resembles the new feature, how the application is organized, and how its interface is put together.